**Getting "Not yet supported" when I pass `vault_ids` in a session update. Wrong syntax?**

Your syntax is not the problem. On a Claude Managed Agents session, `vault_ids` (the vault IDs that serve as MCP credential references) is create-only. The update parameter exists in the SDK, which makes it look usable, but the API rejects it with "Not yet supported".

Attach vaults when you create the session. This affects planning: `sessions.update()` can change `mcp_servers` on an idle session later, but it cannot add vaults. If you expect to connect an MCP server mid-session whose credentials sit in a vault, pass that vault's ID at creation.